**How can I confirm that my edit tool really changed the document?**

My Python MCP server has one tool that replaces text in a document and another that reads documents. I want proof that the edit took effect, not just that the call finished.

**Answer:** Chain the two operations in the MCP Inspector, the browser-based testing tool in the Python MCP SDK. Run the editing tool first, and then immediately run the read tool again on the same document to confirm that the changes were applied correctly. With the example server from the Claude Academy course "Building with the Claude API", that means running `edit_document` to replace some text, then running `read_doc_contents` with the same document ID, such as "deposition.md", and checking the returned content.